**The pause-and-test procedure for refreshes**

Pause-and-test protects your remaining Linked billing connections (Claude Platform OAuth, beta) when `auth.claude.com` may have a fault. Start it when a lost network connection, a `5xx` response, or a timeout made you stop refreshing a customer.

1. Pause refreshes for your other customers.
2. Refresh a single customer as a test.
3. Resume the rest only once that refresh returns new tokens.

A test that gets `invalid_grant` means trying a different customer. Any other outcome means the pause continues while you handle that failure by the normal refresh rules.